The Usage and Cost Analytics API, the Usage and Cost API and the Claude Code Analytics API are reporting APIs that a Console Admin API key can call for its Claude Console organization. The first reports token usage and cost. The second is the legacy API for usage and cost. The third reports on Claude Code productivity. The key has no scopes to choose, so a single key works with all three.